A commercial print shop runs its proofing agents from a server room with public addresses that never change. After a former freelancer mentions still having an old config file, the owner asks how to make a copied key less useful. IP allowlisting, which is in beta, fits organizations whose requests come from fixed public IP addresses that they control.

With it on, covered endpoints, including those for agents, sessions, and vaults, reject requests from unlisted addresses. On the covered Claude Managed Agents (beta) endpoints, this applies to requests made with an API key and to those made with a Workload Identity Federation access token. A leaked key or token becomes much harder to use on those endpoints. For Managed Agents, IP allowlisting works only on the first-party Claude API, and the list applies to the entire organization.